A vintage clothing dealer worries about one thing when uploading in bulk: a photo of a denim jacket landing on the listing for a wool coat. He wants to see which file goes where before anything changes in his shop.

The Bulk Photo & Video Upload for Etsy plugin, listed in the Claude marketplace, puts a review step in the middle of its process. According to its listing, the work happens in three steps. First, Claude matches each file to the right Etsy listing. Second, the seller checks the match. Third, the files are added. The listing words it this way: "Claude matches each file to the right listing, you check the match, then the files are added." Because the check comes before the upload, the dealer sees the pairing of the jacket photo and its listing before that file is added.